Applying and enforcing policies is a capability that MuleSoft's Claude marketplace listing claims for its Model Context Protocol server, and eight listed tools carry policy or control in their names. Sorted by leading verb, they are `apply_policy_to_instance`; `check_policy_conformance` and `check_control_scope_targets`; `create_automated_policy_strategy` and `create_control`; `delete_automated_policy_strategy`; and `fetch_automated_policy_template` and `fetch_control_ruleset`. All eight belong to the MuleSoft MCP server.